The eval-audit-and-sweep skill lives in the `rightmodel` folder of Anthropic's `anthropics/cwc-workshops` GitHub repository, as material for the "Picking the Right Model" workshop at the Code with Claude conference. The materials are not maintained and do not accept contributions. Phase 1 of the skill is an eval health audit, set out in `references/audit.md`. The guide puts the audit first because a broken evaluation suite produces confident-looking numbers that point in the wrong direction, and a sweep across models and parameters over that broken eval multiplies the misdirection.